After a dropped connection, a script may not know whether its answer to a Safety Case got through to Anthropic. It can send exactly the same answer again: the beta Safety Cases API replies with 200 and leaves everything as it was. Changing the answer is another matter. When the case is already closed, a valid but different response produces a 400 error, identified in `error.details.error_code` as `case_closed`.